**Is knowing the external ID enough to get into my customer's EFS transcripts or review role?**

No, it is one of several conditions that must all hold. For an Enterprise Frontier Safeguards (EFS) customer-held S3 bucket, the caller has to:

- be a role with no path in AWS account `804820989669`
- belong to Anthropic's AWS organization, checked by `aws:PrincipalOrgID`
- have a name matching `anthropic-storage-broker-*` for the transcripts role, or `anthropic-review-broker-*` for the review role
- set one of the source identities (session job labels) listed for that role
- send the external ID `anthropic-efs:${OrganizationId}:${UserProfileId}`, or `anthropic-efs:${OrganizationId}` if no user profile ID is set

A principal in another AWS account fails the first condition even with the correct external ID.